A nonconformance report (NCR) that cites no requirement stops the `root-cause-capa` skill in Anthropic's Claude for Manufacturing plugin: that skill blocks on the report and sends a pointer back to the requirement-citation guidance. The reasoning is that a part is nonconforming only against something specific, so an impression such as "it looked wrong" is not enough, and a record lacking a citation is not an NCR. This position comes from the plugin's ncr-writeup skill, in its `requirement-citation.md` reference.